**Why can't I just quote the winning score from each round when I present our Claude cost savings to my manager?**

Those scores run optimistic. An eval-driven cost-reduction search makes three selections in sequence, and each winner is scored on the same data that picked it, so the per-round numbers overstate the combined win. Present the result of the final joint confirm instead. That is a pre-registered run of the full model, prompt and effort configuration, re-sampling effort around the chosen point at n>=3, on held-out cases if any exist. It faces the same three gates as every individual change: a held-out score within the quality band, cost strictly lower beyond the registered margin, and the predicted mechanism visible in the measurements.